The name `initial_events` appears on two resources in Claude Managed Agents (beta): sessions, where it lists events sent at creation, and scheduled deployments. The two do not accept the same event types. A scheduled deployment's `initial_events` can include `system.message`, while a session's cannot. On session creation the list is limited to `user.message` and `user.define_outcome`.